A nightly job at an online bookstore collects the shop's Claude agents into a report. It calls the Anthropic CLI, `ant`, and parses the list as YAML. The maintainer is about to upgrade the CLI and wants a parser that survives the upgrade.

YAML is the wrong format for this script, because the `yaml` form of lists and streams changes in `ant` 2.17.0 to one YAML list. A parser written for the earlier shape would meet a different structure. Scripts should read lists and streams with `--format jsonl`, which is JSON Lines output:

```sh
ant beta:agents list --transform '{id,name,model}' --format jsonl
```

Agents are a beta resource, hence the `beta:` prefix. The `--transform` flag applies a GJSON path, a field-selection expression, to each item, so the report receives only `id`, `name` and `model`.